**Google Cloud's Agent Platform and Amazon Bedrock: data handling in Claude Desktop on 3P**

Google Cloud's Agent Platform and Amazon Bedrock are two inference providers for Claude Desktop on third-party (3P) mode. With either one configured, the app sends conversation content only to the configured inference endpoint and stores it on the local device. Google Cloud governs data handling at an Agent Platform endpoint, and Amazon Bedrock governs it at a Bedrock endpoint. The deployment's compliance posture is determined by two things: the inference provider and the device environment that the customer controls.